A homework-help service has already sent a student's first question to Claude and asked the API to remember the exchange. The student now types, "Can you show that step again?" and the developer needs to send just that line.

With message threads (beta) on the Claude Messages API, this is a continue request. It contains only the messages since the previous response, along with a `thread` field that points to that response's `id`. The relevant parts of the body for `POST /v1/messages` look like this:

```json
{
  "messages": [{"role": "user", "content": "Can you show that step again?"}],
  "thread": {"type": "continue", "previous_message_id": "<previous response id>"}
}
```

The earlier question and Claude's answer are already stored on the server, so they are not resent. The request leaves out `system` and `tools` and still carries the header `message-threads-2026-08-12`. Its response has a new `id`, which the following turn uses.